**Thinking adjustments for quality and cost**

Thinking, the reasoning Claude does before answering on Claude Platform, is worth adjusting when either of two signals about quality and cost shows up. The first concerns quality: hard questions receive shallow answers. The second concerns spending: you pay for more reasoning than routine requests need. Effort is the setting that changes how readily and how deeply Claude thinks. Raise it for shallow answers, and lower it when routine requests cost too much.